Jamf's software vendor review skill is a Claude Cowork skill for the company's structured 12-question review. It researches the vendor, drafts answers, and walks the reviewer through each one for approval. Jamf software engineer Nick Benyo said the reviews had often been late because of the startup cost of manually researching a vendor's capabilities. Speaking to Anthropic about the workflows Jamf had brought into Cowork, he said: "The human is still making the decisions. Cowork just makes sure the process doesn’t stall or come back with the wrong data."